**Worked example: triaging another scanner's results in Claude Code**

Priya's team runs a separate scanner that exports a SARIF 2.1.0 file, `results.sarif`. She wants to know which entries are real, so she uses Vulnerability Triage, a feature of the Claude Security plugin for Claude Code that checks whether listed findings hold up against the code. The input could also be the `CLAUDE-SECURITY-<timestamp>/` directory from an earlier plugin scan. A list should be triaged only when it comes from a source you trust, and Priya trusts her team's scanner.

She intends to ask for patches afterward, so she first makes sure that nothing in the Git checkout is uncommitted or untracked except `results.sarif`. The file paths in her list are relative to the repository root, which is the usual case, so she starts Claude Code there and enters:

```text
/claude-security triage results.sarif
```

The triage creates a new `CLAUDE-SECURITY-<timestamp>/` directory. Inside it she finds the report, `FINDINGS-TRIAGE.md`, and next to it `FINDINGS-TRIAGE.sarif`, which is her original list with a verdict added to the findings.

Rejected findings are grouped in the report under **Not validated**. Priya reads that group herself, because the triage is more likely to turn down a real finding when the list describes it in only a few words. Several entries from her scanner are that short, so she compares them with the code by hand.

At the end, the triage offers to turn the valid findings into patches, and she accepts right away. Had she committed, pulled, or switched branches before accepting, she would have needed to run a new triage.